An edit that has to be repeated across files is a job that takes many tool calls in Claude Code. For work of that kind, Anthropic offers a mode where the related calls are combined by Claude into a single piece of JavaScript. Its name is Code Mode, and Anthropic labeled it experimental in the claude.com changelog on November 23, 2026.